**Design note: what Claude Viewer can download on Claude Models on Google Cloud (Anthropic managed)**

We plan to give analysts `roles/claude.viewer` on our Google Cloud project for Claude Models on Google Cloud (Anthropic managed). This note records how far that read-only role reaches, because several `get` permissions cover content as well as metadata.

**Files.** The permission `files.get` authorizes two routes: `GET /v1/files/{file_id}` for metadata and `GET /v1/files/{file_id}/content` for the file itself. Viewer holds it alongside User and Admin, so analysts can download files. They can also enumerate files, since `files.list` (`GET /v1/files`) is held by all three roles. Uploading and removing are out of reach: `files.create` (`POST /v1/files`) and `files.delete` (`DELETE /v1/files/{file_id}`) belong to Admin and User only.

**Message batches.** The same pairing appears in `messageBatches.get`. It covers batch metadata at `GET /v1/messages/batches/{message_batch_id}` and the results at `GET /v1/messages/batches/{message_batch_id}/results`. All three predefined roles have it, which means a Viewer can read batch results.

**Skills.** Four routes fall under `skills.get`:

- `GET /v1/skills/{skill_id}`
- `GET /v1/skills/{skill_id}/versions`
- `GET /v1/skills/{skill_id}/versions/{version}`
- `GET /v1/skills/{skill_id}/versions/{version}/content`

The top-level listing, `GET /v1/skills`, uses `skills.list`. Admin, User and Viewer hold both permissions, so analysts can browse skills and fetch a version's content.

**Decision.** Viewer suits the analysts, who want to pull files, batch outputs and skill content into their own tools. Anyone who must upload or delete a file gets `roles/claude.user`.